A single API key that works across all of a company's Claude organizations comes from the parent organization console in centralized management (beta, Enterprise plans). The parent must have at least one Claude Enterprise organization beneath it. Because the key can't be displayed a second time, the admin should have a safe place ready for it before starting. On the API keys page at admin.claude.com, the sequence is "Create key", then a name and scopes, then "Create", and finally "Copy key".